CMS coverage decisions, HCPCS codes and Part B drug pricing make up the "US market access" category in one regulatory research plugin for Claude. A separate category, "International standards", draws on GHWP, ISO, PIC/S, IMDRF and ICH. Both categories come from the dataset coverage stated on the Claude Marketplace listing for Rhizome AI.